Mid-conversation system messages, meaning system messages placed partway through a Claude API conversation, carry the on and off signals for an orchestration mode (session-wide default fan-out to parallel subagents). Because the signal travels in these messages, the top-level `system` field is left exactly as it was, and the cached prefix stays intact through each toggle. The technique works only with models and platforms that support mid-conversation system messages, so a developer should check support first.